Samira chats with Claude every day for her work as a technical writer. On the side, she is starting a small program that would call Claude from her own code to tidy up draft headings. She wonders whether a subscription she might buy for heavy personal use contributes anything toward those programmatic calls.

The Claude Ultra plan does. Ultra plans include monthly credits for the Claude API, which is what a program like hers would call. The credits are one of the plan's benefits, alongside 10 times the Pro plan's usage every week and access to Claude Code for terminal-based coding.

For Samira, this means an Ultra subscription serves both her daily use and, through its monthly API credits, her side project. Ultra is a plan for individual consumers, sold as a monthly subscription at $200 per month on the web. Mobile pricing may vary by app platform.